**Q: Got a 400 from the Claude API while retrieving a skill. Where in the response do I find out which error it was?**

Look in the response body at `error.details.error_code`. For the Get Skill endpoint (`GET /v1/skills/{skill_id}`), that nested field carries the specific code, for example `organization_on_hold`. The path runs from the `error` object into `details` and then to `error_code`. The other code listed for this endpoint, `claude_code_key_creator_not_member`, appears in the same place. Both come with HTTP status 400, so compare the `error_code` value to distinguish them. The call can also fail with the general HTTP errors that any method may return.